Greg, a site reliability engineer, wrote a screening script for Claude Code that rejects a few commands and approves everything else. He then turned on auto mode, where a classifier reviews actions instead of him, and an `rm -rf` command ran without the classifier's approval.

His script is a `PreToolUse` hook, and its default answer caused this. In auto mode, a `PreToolUse` hook in a settings file or in a plugin's `hooks/hooks.json` can approve a tool call that the classifier would block. Returning `"allow"` for `rm -rf` lets the command run without the classifier's approval.

Greg should keep the denials and change the fall-through case. For calls the hook doesn't deny, it should print nothing and exit 0 instead of returning `"allow"`:

```bash
exit 0
```

Auto mode then decides on those calls.